# Copyright License and Patent License Compared: Anthropic Terraform Individual CLA v2.2

The Individual Contributor License Agreement (CLA) v2.2 of the Anthropic Terraform project has contributors grant two licenses, one in section 2 and one in section 3. Both go to Anthropic, PBC and to recipients of software that it distributes. "The Work" below means the products owned or managed by Anthropic to which contributions are submitted.

| | Section 2: copyright license | Section 3: patent license |
|---|---|---|
| Shared terms | Perpetual, worldwide, non-exclusive, no-charge, royalty-free | Perpetual, worldwide, non-exclusive, no-charge, royalty-free |
| Revocability | Irrevocable | Irrevocable except as stated in section 3 |
| Permitted acts | Reproduce, prepare derivative works of, publicly display, publicly perform, sublicense, distribute | Make, have made, use, offer to sell, sell, import, otherwise transfer |
| Object of those acts | The contributions and such derivative works | The Work |

The patent license has a limit on its reach. It applies only to patent claims that the contributor can license and that are necessarily infringed by the contribution alone, or by the contribution combined with the Work it was submitted to.

Section 3 also contains a termination rule. If an entity institutes patent litigation, including a cross-claim or counterclaim in a lawsuit, alleging that a contribution or the Work constitutes direct or contributory patent infringement, any patent licenses granted to that entity under the agreement for that contribution or Work terminate. The termination takes effect as of the date the litigation is filed.

Neither grant transfers ownership. Apart from the license granted in the agreement, contributors keep all right, title and interest in what they contribute.